The Centre for Population Genomics is a joint initiative of the Garvan Institute of Medical Research and the Murdoch Children's Research Institute. Professor Daniel MacArthur, who works there, told Anthropic that it focuses on ways genomics can improve medicine, and in particular on implementing these technologies equitably across different populations. He said its projects include a partnership with underrepresented communities across Australia to make sure they are represented in future genomic resources, and that it also has a strong focus on improving the diagnosis of genetic disorders.